Low `cache_read_input_tokens` on the Claude API does not always point to a cache-breaker, meaning a change between requests that invalidates the prompt cache. Two cases are exceptions. A workload whose input is mostly unique per-request payload can never cache that payload. Misses can also be artifacts of concurrent batch requests. Neither case is a breaker, and neither has a fix.